# Timeline of a failing request in the Anthropic Ruby SDK

**Stage 1: sending.** The request leaves through the `anthropic` gem's own Net::HTTP transport, part of the runtime tier in `lib/anthropic/internal/**`. That tier, which also contains a multipart writer and an SSE decoder, is provider-agnostic and dependency-free, so the gem can stream both ways without pinning an HTTP stack on the application.

**Stage 2: no answer.** If the transport fails and there is no status, the failure is an `APIConnectionError`, or its subclass `APITimeoutError`. The client counts it as retryable.

**Stage 3: an error answer.** When the service responds with 408, 409, 429 or a 5xx status, the SDK retries before raising anything. The `x-should-retry` header can also decide: the SDK follows whatever it says.

**Stage 4: the retry policy finishes.** Only at this point is an `APIStatusError` raised. The factory method `APIStatusError.for` maps the status to a concrete class among `BadRequestError`, `AuthenticationError`, `PermissionDeniedError`, `NotFoundError`, `ConflictError`, `UnprocessableEntityError`, `RateLimitError` and `InternalServerError`; any other status yields a plain `APIStatusError`. The exception exposes `url`, `status`, `headers`, `body` and `type`, the last parsed from `error.type` in the body.

**Stage 5: a failure mid-stream.** A streaming response can open successfully and later deliver an `error` event. The SDK passes that event through the same `APIStatusError.for` factory, working from the response that is already open. In this case `type` is more informative than `status`. On Bedrock, the binary event-stream is decoded by code in `helpers/bedrock/`, applied from that client's `provider_middleware`, because provider-specific decoding stays out of the runtime tier.